**`retries_exhausted` after scripts were paused for unread output**

`retries_exhausted` can close a long wait in Claude Managed Agents (beta) with async tools. After a stop other than the budget, the server can still pause scripts because the agent has a lot of unread output. Unless a call waits on you, the primary thread stays `running` until you send a message or an interrupt. After a few hours with neither, a `session.error` event arrives and the thread idles with `retries_exhausted`. The server ends the paused scripts instead on a subagent's thread, and on the primary thread after an `exhausted` error from outside a model request.